**Trying a shared Claude Code plugin for a single session**

*Someone emailed me deploy-helper as a zip. I want to try it once. Do I need to unzip it first?*

Unzipping is optional. Start Claude Code from your shell with the `--plugin-dir` flag:

```bash
claude --plugin-dir ./deploy-helper
```

The path you pass can be any of three things: a clone of the plugin's repository, the unzipped folder, or the `.zip` file itself. So you can point the flag directly at the attachment you saved.

Loading a plugin this way lasts for one session only. To have it in every session, move the plugin directory, with its `.claude-plugin/plugin.json`, under `~/.claude/skills/`, which works unless your administrator has blocked skills-directory plugins. You're running the copy you were sent, so it won't update automatically.